**Solver, critic, auditor: good roster for a manuals chatbot?**

*I've always read that more agents means better answers. For Q&A over our product manuals on Claude Managed Agents, I sketched one agent to answer, one to critique and one to audit.*

Drop the critic and the auditor. In Managed Agents (beta), a roster of subagents or a dynamic workflow run exists for work that breaks into independent pieces. Your three roles all touch the same answer, redoing or grading it, and that multiplies the cost of every reply. An agent that takes questions one at a time, whether document Q&A, a tutoring solver or a support agent, should work out each answer itself, with no extra solvers, checkers, voters or auditors. If whoever commissioned the bot explicitly asks for a checker, build it and tell them what it adds to each answer's cost.